**Worked Example: Seat Changes Across One Monthly Cycle of a Claude Team Plan**

Consider an organization with a monthly Claude Team plan bought directly on the web. It has 10 Standard seats, and P stands for the monthly Standard seat price. Tax is ignored here.

**Start of the cycle.** The subscription invoice bills the seats present on that day, so the seat charge is P × 10. Had the organization chosen annual billing, it would be invoiced once a year, for P × 12 × 10.

**An owner adds two members.** The plan gains two seats mid-cycle. A seat change invoice is issued immediately instead of waiting for renewal. It is prorated, meaning it covers only the portion of the cycle still remaining, so the charge for the two seats is below P × 2.

**An owner upgrades one seat from Standard to Premium.** This is invoiced right away as well. The organization pays the difference in price between the two seat types, prorated over what is left of the cycle.

**An owner removes three members.** Nothing is issued: no invoice and no credit. The plan still has 12 seats, and the three freed seats can be assigned to other people.

**Renewal.** The outcome depends on what the owner does first. If the seat allocation, the total number of seats on the plan, is left at 12, the next subscription invoice charges full price for all 12, occupied or not. To pay for only nine, the owner has to reduce the total seat allocation before the plan renews.